**TRES setting categories: Cost Basis to ERP Integration**

The `tres-settings-management` skill in the TRES Finance plugin for Claude Code describes what each setting category controls. Five of them are:

- **Cost Basis**: how gains and losses are calculated (FIFO, LIFO, etc.), per-wallet vs org-wide, impairment.
- **Commit Pipeline**: automatic data processing schedule, priority, stuck detection, sync hours.
- **Internal Transfers**: how transfers between the org's own wallets are detected and matched.
- **Pricing**: where asset prices come from, stablecoin pegging, swap alignment.
- **ERP Integration**: how data syncs to accounting systems (NetSuite, Xero, QuickBooks).